**Mitratech Legal: TeamConnect Work Inside Claude**

Mitratech Legal is a plugin offered in the Claude marketplace. It links Claude to the Mitratech Legal Platform with ARIES™, so that a person can handle Mitratech TeamConnect matters, invoices, approvals and records while working in Claude. Its listing describes three broad purposes: finding information, summarizing matters, and taking action across legal work held in TeamConnect.

The listing breaks these purposes into four capabilities.

The first is retrieval and summary. With the plugin, Claude can locate matters, contacts and other TeamConnect records and produce summaries of them.

The second concerns billing. Claude can go through invoices, including the individual line items on them, and it can look up the rates and hours of timekeepers.

Approvals are the third area. Claude can list the approval requests that are waiting on the user.

The fourth capability is the one that adds to or alters what TeamConnect holds. Starting from a document, such as a complaint or a demand letter, Claude can prepare a new matter. It can also create records and update fields.

Taken together, the first three capabilities gather or review what is already in TeamConnect, while the fourth puts new or changed information into it. A single user might draw on several of them in turn, for example by asking Claude to summarize a matter, then to review an invoice, and then to show which approval requests are still waiting.